Results from parallel subagents arrive as structured JSON in Anthropic's orchestration mode example for the Claude API, where a session-level switch makes fan-out to subagents the default. They avoid prose because each subagent has a tool for reporting, named `report_findings`. Bash in the same example runs locally, through the Anthropic-defined tool `bash_20250124`.